**Firing events at a mod from a test**

A test for a Claude Code mod has to play Claude Code's role: it triggers events such as `tool.call`, `command.run`, `prompt.submit`, `session.start`, and `turn.complete`, lets the mod's hooks handle them, and receives the result. Each event has a matching method, so `command.run` is fired by `$.command.run`. Settings hook events are fired by the `$.classic` methods, such as `$.classic.Stop`. All of these hang off the test function's own `$` argument, which should not be confused with the mods API that hooks are given.